**Q: I was about to write a helper that appends "you have N tokens left" to every tool result for my Claude Haiku 4.5 agent. Is there a format I'm supposed to follow?**

Skip the helper, because the Claude API already does this on Claude Haiku 4.5 and Claude Sonnet 4.5, the two models with context awareness (tracking how much context window remains). Each time a tool call finishes, the API tells Claude how much capacity is left, using a tag like this:

```xml
<system_warning>Token usage: 35000/200000; 165000 remaining</system_warning>
```

In this example 35000 of 200000 tokens are used and 165000 remain. The API injects the tag automatically, and you never send it yourself. No other Claude model gets these updates. Claude Sonnet 4.5 is retired on Anthropic-operated platforms; partner-operated platforms follow their own retirement schedules.